When you want to know which code and packages are behind a figure or table in Claude Science in Claude, open that figure or table and select **Details**. Former users of the closed Claude Science desktop app knew this capability under the name Provenance, and **Details** is the way to get it in Claude.